An administrator who has saved the Claude for Outlook manifest file, because deploying the add-in from the store did not work, next has to get that file from their device into Microsoft 365. The path begins in the Microsoft 365 Admin Center (admin.microsoft.com) and runs through Settings and Integrated apps. On that page, the commands to select are Upload custom apps and then Office Add-in, followed by the choice to upload a manifest file from the device.